`switchCamera()`, `switchMicrophone()` and `switchSpeaker()` are the media stream methods that change the active device in the Zoom Video SDK for Web. Each is awaited and takes the ID of the new device. The Zoom plugin's video-sdk/web skill pairs them with `getCameraList()`, `getMicList()` and `getSpeakerList()`, which return the available devices.

```javascript
// Get available devices
const cameras = stream.getCameraList();
const mics = stream.getMicList();
const speakers = stream.getSpeakerList();

// Switch devices
await stream.switchCamera(cameraId);
await stream.switchMicrophone(micId);
await stream.switchSpeaker(speakerId);
```